Having Microsoft 365 Excel is not enough on its own to use Claude inside a workbook, because the age of the build matters too. An older Microsoft 365 Excel build that falls below the threshold for SharedRuntime, which the add-in requires, is an unsupported version. On such a build the Claude for Excel add-in does not run.